An organization may want plugins that people install in Claude Code to overrule a settings deny rule on `tool.check` again, the way they could before the built-in `sec-default` mod began holding deny rules. One switch restores that, and it is not selective: along with deny rules, it opens every other deny and every ask held on that event to a person's plugins. Administrators turn it on in managed settings, in the `pluginConfigs` entry `cc-plugin-sec-default@builtin`, under the name `allowModsToOverrideDenyRules`.